A team that reaches Claude through Google Cloud and writes Rust did not have to worry about which version it used: Claude Models on Google Cloud was supported in its Anthropic managed and Google managed forms alike. Microsoft Foundry, Claude Platform on AWS, Amazon Bedrock, and the Claude API itself were supported too. The library covering them was the Rust SDK, released in public beta on December 16, 2026.